**Q: I just finished onboarding with the privacy-legal plugin from claude-for-legal. Where did all my answers end up, and why keep them in one file?**

The `cold-start-interview` skill of Anthropic's privacy-legal plugin writes your practice profile to this path, creating any parent directories that don't exist yet:

```
~/.claude/plugins/config/claude-for-legal/privacy-legal/CLAUDE.md
```

The sections of that file follow the plugin's template at `${CLAUDE_PLUGIN_ROOT}/CLAUDE.md`, which serves as the scaffold. One file holds the profile so that every other skill in the plugin reads from the same understanding of your team. Once the file is written, the skill's last steps are to show you a summary and offer a first task.